Enterprise Admin API keys in Claude Enterprise carry scopes, which are named permissions that each unlock certain endpoints, and those scopes can come from more than one API. One key might hold `read:analytics`, which reads reports through the Claude Enterprise Analytics API and the Usage and Cost Analytics API, along with `read:spend_limits`, which reads member spend limits and increase requests through the Spend Limits API. That single key can then call both sets of endpoints.